Total sales beat expectations, but an analyst covering an industrial company suspects that one division did all the work. He needs a page that shows where the revenue came from.

The one-page Revenue Analysis in the earnings-analysis skill's report template, in Anthropic's anthropics/financial-services repository, is built for that question. It explains the total revenue beat or miss and breaks revenue down by segment, geography or product. It covers year-over-year (YoY) and sequential trends, and it compares results with guidance if the company provided any.

Its Quarterly Revenue Progression table runs four quarters, Q[X-3] through Q[X], for total and segment revenue, with YoY and quarter-over-quarter (QoQ) change:

```
                        Q[X-3]  Q[X-2]  Q[X-1]  Q[X]    YoY Chg  QoQ Chg
Total Revenue ($M)      X,XXX   X,XXX   X,XXX   X,XXX   +X%      +X%
  [Segment A] ($M)      XXX     XXX     XXX     XXX     +X%      +X%
```